Caching tool definitions in the Claude API normally means marking the last tool as the prompt caching breakpoint, but with an MCP toolset you have no say over which tool comes last. The API handles this for you: it moves the breakpoint onto whichever expanded tool ends the set. To get that result, write `"cache_control": {"type": "ephemeral"}` directly on the `mcp_toolset` entry.